`MCP::Client::Stdio` is the stdio transport class of the Ruby `mcp` gem, the library used for Model Context Protocol (MCP) clients in Ruby. It receives the command that launches the server and an array of arguments, here the path to the server script. The transport is handed to `MCP::Client.new`, and `connect` opens the connection:

```ruby
transport = MCP::Client::Stdio.new(command: command, args: [server_script_path])
client = MCP::Client.new(transport: transport)
client.connect
```